**Reusing `memory_resource` in a new session**

`memory_resource` is the entry in a session's `resources` array that attaches a memory store, a container of text files in the Claude Managed Agents public beta. Passing the same entry to a brand new session gives the agent access to what it saved about a returning user. In the Anthropic Python SDK, with `store`, `agent` and `environment` already created:

```python
memory_resource = {
    "type": "memory_store",
    "memory_store_id": store.id,
    "access": "read_write",
    "instructions": (
        "This customer's personal preferences: sizes, style, budget, and "
        "materials to avoid. Check it at the start of every conversation "
        "and update it whenever you learn something new."
    ),
}

session_two = client.beta.sessions.create(
    agent={"type": "agent", "id": agent.id, "version": agent.version},
    environment_id=environment.id,
    resources=[memory_resource],  # same store, new session
)
```